**My link says "security-center" but I was told to look for Security posture**

*A teammate pasted claude.ai/admin-settings/security-center into our chat and called it the Security posture page. When I open it, the heading reads Security Center. Did she send me the wrong link?*

She sent the right one. Both names refer to a single page in claude.ai. **Security posture** is the label of the item under **Organization settings**, and selecting that item opens claude.ai/admin-settings/security-center, a page whose heading is **Security Center**. Other text on the page uses the heading's name too, such as the **Turn off Security Center** action and the **Security Center is off** message. To reach the page without the link, go to **Organization settings** and choose **Security posture**.